Your own authorization service, once it takes the place of the built-in roles in self-hosted Claude Managed Agents, turns off scheduled deployments, the feature that runs an agent at set times. The feature becomes unavailable, and the deployments that already exist stop running. No alert announces the stop. On such a server, recurring work has to come from an outside scheduler such as cron, which starts each session.